**Troubleshooting: setting up and extending the Small Business plugin in Claude**

*I'm not sure my account can use it.*
The plugin needs one of five plans: Pro, Max, Ultra, Team or Enterprise. The desktop app is optional, since the plugin can be added either in Claude on the web or in the Claude desktop app.

*I can't find where to add it.*
Look under **Customize** in Claude's left sidebar and select **Plugins**. From there, open **Discover**, select **Small Business**, select **Add**, and connect your tools when asked. Every skill in the plugin is available once it has been added.

*I keep writing long prompts that spell out every step.*
That effort isn't needed for tasks the plugin covers. A plugin bundles skills with the connectors they read from, and each skill already holds the instructions for a specific task. Claude knows the steps for a range of jobs as soon as the Small Business plugin is installed, so a few words are enough.

*One of my tools has no official connector.*
Run `build-connector`. This skill connects Claude to a tool that doesn't have an official connector yet, and it uses the Claude connector directory and Zapier.

*None of the included skills matches a chore I repeat by hand.*
Use `build-agent`. It turns a task you keep doing manually into a skill of your own, which you can then run by name or on a schedule.